Dana's husband has just joined the Navy, and she is new to military life. A search for family support returns hundreds of links, and she cannot tell which ones anyone has checked. She already uses Claude and wonders whether it can draw on something more dependable than a pile of search results.

Military and Veteran Family Assistant answers that need. It is a connector listed in the Claude marketplace, described as "An assistant to help military and veteran families find and access resources." What it gives Claude is a reviewed list of programs for military and veteran families, so Claude has a checked set of programs to work from when Dana asks for help. To set it up, she opens the listing at https://claude.com/marketplace/plugins/military-and-veteran-family-assistant and selects Add to Claude.